**QA lead here. The developers say the tool definitions for our Claude API calendar assistant are carefully written, so they consider it done. Is there anything left for my team?**

Yes: verify that Claude actually uses those tools correctly, and do it across various scenarios. Testing tool interactions is part of effective tool use, alongside writing good definitions. For a calendar assistant, you could try a plain booking request, a request with the date missing, a message that needs no tool at all, one where two tools both look plausible, and a case where the tool returns an error. In each, look at whether Claude picked the right tool and supplied sensible inputs. If it chose wrongly, review that tool's description, since Claude relies heavily on descriptions to understand when and how to use tools.